**Getting prompts and responses into the telemetry export**

An agency on Claude for Government that wants its OpenTelemetry collector to receive prompt, response, or tool content from Claude Desktop has to opt in, because the default selection is empty. The exported content covers only the categories picked, and it travels to the agency's collector, never to Anthropic. The categories are chosen on the Config page under **Telemetry content capture**.